**Comparing two prompt versions fairly in Claude Managed Agents**

A controlled comparison of v1 and v2 of a prompt requires knowing exactly which version each session ran. A bare agent ID string cannot guarantee that, since it resolves to the latest version. The mechanism that does is version pinning: in the Python SDK, pass a dictionary as `agent=` to `client.beta.sessions.create`.

```python
for version in (1, 2):
    session = client.beta.sessions.create(
        agent={"type": "agent", "id": AGENT_ID, "version": version},
        environment_id=ENV_ID,
    )
```

Each session then runs the version named in its dictionary. `AGENT_ID` identifies the agent and `ENV_ID` identifies its Environment (container template).